**How to hand a large refactor to a coding model**

Write out the whole specification first, provide it at the start, and let the model work. That approach gets the best performance from Claude Opus 5, which delivers full implementations instead of placeholder code or stubs. A larger refactor is one of the difficult tasks where this model is strongest, along with features that span multiple files and features built end to end. For a single-turn edit, expect good results but a smaller improvement over earlier models.